**Shell one-liner to grab the GitHub OIDC token for Claude API federation?**

In a GitHub Actions job that has the `id-token: write` permission, use two environment variables from the runner: `ACTIONS_ID_TOKEN_REQUEST_URL` and `ACTIONS_ID_TOKEN_REQUEST_TOKEN`. Call the URL, send the request token as a bearer credential, and append your audience as a query parameter:

```yaml
- name: Fetch GitHub OIDC token
  run: |
    curl -sS -H "Authorization: Bearer $ACTIONS_ID_TOKEN_REQUEST_TOKEN" \
      "$ACTIONS_ID_TOKEN_REQUEST_URL&audience=https://api.anthropic.com" \
      | jq -r .value > /tmp/gha-jwt
```

Here `jq -r .value` extracts the JSON Web Token (JWT) from the response, and the redirect saves it to `/tmp/gha-jwt`. That JWT is the identity token which Workload Identity Federation exchanges for a short-lived Anthropic access token. The request token only authorizes the call that fetches it.